**After a Migma campaign goes out, can I check results in Claude and use them for the next one? That's my understanding, but I want to be sure.**

Your understanding is correct. Once you have sent with Migma, the email marketing plugin for Claude, you can ask for four measures: delivery, opens, clicks and bounces. Claude then takes your strongest signals from those results and turns them into the brief for your next email. Migma's Claude marketplace listing sums up the idea by saying that every campaign teaches you something and "the next one starts smarter."